An analyst building a chart of tool usage finds one enormous bar labelled `mcp_tool` and assumes the Claude Code export is broken.

This is the expected output when `OTEL_LOG_TOOL_DETAILS` isn't set. In that case, Claude Code's `tool_result` and `tool_decision` OpenTelemetry events omit argument content and replace `tool_name` with the literal `"mcp_tool"` for user-configured MCP servers. Some context survives: `tool_result` keeps `mcp_server_scope`, and `tool_decision` keeps `tool_source`.

One exception applies. For Claude Desktop's in-process servers, in sessions that Claude Desktop owns, both events also keep the `mcp_server_name` and `mcp_tool_name` pair inside `tool_parameters`.

To break the bar into individual servers and tools, the analyst has the team set `OTEL_LOG_TOOL_DETAILS=1` with the logs exporter enabled.